**I set the thinking type to `"disabled"` on Claude Sonnet 5.5 and got a 400. Isn't that how you switch thinking off?**

Not on this model: Claude Sonnet 5.5 rejects the `"disabled"` type with a 400 error. Adaptive thinking, the mode in which the model decides how much to think, is on by default, so omitting the thinking setting doesn't turn it off either.

To stop up-front thinking, send the lowest setting available:

```
thinking: {type: "between_tools"}
```

One condition applies. Use `between_tools` with effort at `high` or below, effort being the control for thinking depth, latency and cost. The default effort for Claude Sonnet 5.5 on the Claude API is `high`, so a request that leaves effort alone already meets that condition.